Cache writes in Claude's prompt caching occur only at the breakpoint, the block where `cache_control` applies. A later request's lookback, its search for earlier entries, can find only what previous requests wrote at their own breakpoints. It does not discover stable content sitting behind the breakpoint. If the breakpoint block holds a timestamp, per-request context or the incoming message, the prefix hash differs on each call and never matches, so the unchanged material ahead of that block goes unread.